During a long audit of a bus company's timetable data, the agent pauses for several minutes, then reports that its local test database isn't responding and that its unpacked route files are missing. A partly written report is still in place.

This is what the 1-hour limit looks like in self-hosted Claude Managed Agents on Kubernetes or Docker Compose. After about 1 hour the sandbox stops and the turn continues in a new one, which usually starts within about 2 minutes on Docker Compose and about 6 minutes on Kubernetes.

Each symptom follows from what carries over. The route files were unpacked into `/tmp`, whose files are lost. The test database was a background command, and those are not restarted. The report was in `/workspace`, where files are kept, including any that the interrupted tool call left. Unpacking into `/workspace` and relaunching background commands when they're missing avoids both problems.